While planning a research assistant for a real estate agency, a developer lists three abilities: query the agency's listings database, edit report files, and search the web. She can't tell which of them need execution code from her.

Tools on the Claude API differ primarily by where the code runs. Every tool falls into one of three buckets, and the bucket sets the application's responsibilities.

- **User-defined tools (client-executed):** she writes the schema, runs the code, and returns results. The listings query belongs here.
- **Anthropic-schema tools (client-executed):** Anthropic publishes the schema and her application handles execution. File editing maps to `text_editor`.
- **Server-executed tools:** Anthropic runs the code once she enables the tool in her request. Web search maps to `web_search`.

She therefore writes execution code for the first two abilities and only enables the third.